**`effort` in a system message's `output_config`**

`effort` states how much effort the model should put into its response. In the Claude API's beta Messages endpoint it can be set inside the `output_config` of a `role: "system"` message, where it applies per turn. The five valid values are `low`, `medium`, `high`, `xhigh` and `max`. Higher levels may result in more thorough analysis but take longer.

```json
{"role": "system", "output_config": {"effort": "xhigh"}}
```